**Timeline: from connection check to first save in a rebalance review**

This is the order of events that the portfolio-rebalance-review skill in Anthropic's Claude for Financial Advisors plugin sets for Step 2b, its risk and stress-test analytics.

1. **Check the connection.** Claude searches for the analytics platform's tools (BlackRock Advisor Center is the skill's example) under the platform's own name, not a guessed `mcp__*` prefix. The search happens even when the advisor has said nothing is connected. If tools turn up, the step is part of the review rather than an offer.
2. **List what is saved.** The analytics need a saved portfolio, so Claude lists the advisor's saved households and saved portfolios. Custodian-synced accounts are never in these lists. An entry not named for this household isn't used without asking, as a different client on the same model may hold identical funds.
3. **Resolve the match.** One current match is named and used with no question. Several plausible candidates, or one older than the review period, lead to a question showing names and dates, with three kinds of answer: analyze an existing one, save today's holdings, or leave the analytics out. The save option says that picking it is the advisor's OK to a save Claude can't delete.
4. **Ask for the save.** When a save is needed, the request comes as late as possible, after the listing and the security search have returned. It goes last in the message so that a bare "yes" answers it, and Claude then ends its turn.
5. **Save.** The saved book holds only the holdings gathered in Step 1, with any proxy or exclusion the advisor named for a position that wouldn't resolve. Sample, stand-in or illustrative positions are never written.
6. **Later saves.** Agreement is sought once per conversation. Step 4b's proposed book is saved without another request, and Step 6's close names every save.